**Running and evaluating test cases in skill-creator**

The skill-creator skill, published in anthropics/claude-plugins-official, treats running and evaluating a skill's test cases as "one continuous sequence" and tells Claude not to stop partway through. It attaches a prohibition to this stage as well: "Do NOT use `/skill-test` or any other testing skill." Claude is therefore expected to carry the evaluation from its first step to its last using skill-creator's own steps.